A team deciding whether to move its cloud workloads to Amazon Web Services (AWS) or stay where they are can get a recommendation from a plugin in the claude.com plugin marketplace. The tool looks at the current provider's usage, geography and billing data, estimates what matching AWS services would cost, compares the two, and then advises either migration or continued use of the existing provider. It costs nothing to use and is called Migration to AWS, with the identifier migration-to-aws.